# Worked example: replacing an old chatbot with Claude Tag at Carvana

**Situation.** Carvana, the online car retailer, had homegrown Slack bots that a small team had to maintain. After adopting Claude Tag, an AI agent that works in Slack channels, Carvana needed to move off them. Anthropic's Carvana case study describes how the migration itself became a job for Claude Tag, which defaulted to the Opus 5 model when the study was written.

**Step 1: give the instruction.** A member of the Pathfinders, Carvana's internal testing group, pointed Claude Tag at the outgoing chatbot with one prompt:

```
Watch all of the answers from that chatbot, which has skills to do the work, and pick up all the things you need to pick up in order to replace it.
```

**Step 2: let it observe.** Claude Tag worked through the old bot's output for a week or two.

**Step 3: switch.** The team moved over soon after.

**Other ways Carvana put Claude Tag to work.** Ongoing duties were also handed over without a person prompting each run. Some teams scheduled Claude Tag to look at pipelines and feature flags every hour, identify problems and begin the appropriate follow-up. Their reasoning was that some issues do not need to interrupt an engineer in real time.

**How uses traveled between teams.** Adoption across Carvana was organic. When an investigation succeeded, teams shared it in open Slack channels, and other teams could then see how Claude Tag worked and identify additional use cases.